Long-lived subagents are delegated agents that keep their context from one subtask to the next. In a Claude Fable 5 setup they bring two benefits. They save time and cost through cache reads, and they avoid the bottleneck of waiting on the slowest subagent. They accompany the preference for asynchronous communication between the orchestrator and its subagents over blocking until each returns.